Festival coordinators do a bit of everything, so the developer of a film festival's staff assistant wrote 26 small instruction packages, from screening schedules to guest travel. She intends to attach every one to each Claude API call.

The packages are Agent Skills, and a Claude API request supports at most 20 of them. Twenty-six will not fit, which leaves two options.

The first is consolidation: merge narrow Skills into broader ones, such as folding several venue-related Skills into one, provided evaluations confirm that the merged Skill performs equivalently. The second is routing: the application sends requests to different Skill sets by task type, so a programming question carries the scheduling Skills and a hospitality question carries the travel ones.

The ceiling is not a target. Too many active Skills can hurt selection, so she should measure recall accuracy as she adds them.